**Choosing a node for structured Jira content**

A warning callout in a Jira Cloud comment is a `panel` whose `panelType` is `warning`; the other values are `info`, `note`, `error` and `success`. Headings use `heading` with a `level` from 1 to 6, lists use `bulletList` or `orderedList` with `listItem` children, and code goes in `codeBlock` with attrs like `{"language": "python"}`. Tables combine `table`, `tableRow` and `tableCell`, and `paragraph`, `blockquote`, `rule` and `mediaSingle` are also common. Inline styling comes from the marks `strong`, `em`, `code`, `strike`, `underline`, `link` and `textColor`. Anthropic's claude-tag-plugins jira plugin lists all of these as parts of Atlassian Document Format.